# Exercise: interpret a stream log from an advisor request

**Problem.** A streaming Messages API request includes the advisor tool (beta, header `advisor-tool-2026-03-01`), which lets an executor model consult a stronger advisor model. A logger recorded these server-sent events in order:

1. A `server_tool_use` block with `name: "advisor"` opens.
2. `content_block_stop` closes it.
3. A `ping` arrives, then another about 30 seconds later.
4. `content_block_start` delivers an `advisor_tool_result`.
5. Executor output streams again.
6. `message_delta` arrives.

(a) Where does the pause begin? (b) Do the pings signal a fault? (c) A colleague's log has no step 3. Is it incomplete? (d) Why are there no deltas after step 4 for the advice? (e) Where are the advisor's billable tokens?

**Solutions.**

(a) At step 2. Step 1 announces that an advisor call is starting, and the executor's stream pauses once that block closes.

(b) No. They are the standard SSE keepalives, emitted roughly every 30 seconds, and they are the only traffic while the advisor works.

(c) Not necessarily. A short advisor call might finish without any ping appearing.

(d) The advisor sub-inference does not stream. Its result comes fully formed inside the single `content_block_start` event.

(e) In step 6. The `message_delta` event carries the updated `usage.iterations` array, where the advisor's counts sit in an entry with `type: "advisor_message"` and are billed at the advisor model's rates. Entries with `type: "message"` are billed at the executor model's rates. The top-level `usage` totals cover the executor alone, so reading them would miss the consultation's cost.